**Help a newcomer out: the error says my token is "unusable" even though I copied it perfectly. What happened, and can the turn be saved?**

The code `resumption_token_unusable` is a 400 error from Resumable Messages, a beta feature of the Claude API that resumes an unfinished turn from a token. Three situations trigger it: the token has expired, your request falls outside the token's scope, or the API can't use the token.

The scope case is recoverable with the same token, so send the request again from inside the scope. In the other two cases, continue the turn without a token. You can start again without the turn's blocks, or prepare the turn and send a `user` message after its complete blocks.